A freelance developer building a recipe-planning agent has been trimming prompts all week to save money. Now the answers feel worse, and she cannot tell which edit caused it or how much she actually saved, because she never recorded the starting point.

The Claude Cookbook guide "Cost Optimization on the Claude API" puts a preparation step ahead of every cost lever. First get the use case working on a capable model, then build an eval (a test of output quality), then measure a baseline. The guide's Python notebook uses Opus as its default workhorse:

```python
OPUS = "claude-opus-5"
MODEL = OPUS
```

Her recipe agent may warrant a different intelligence ceiling than `claude-opus-5`. The baseline eval is what helps her identify the right starting model, and it gives her a reference for comparing each later change.